An engineer has written a check for Anthropic's small-business plugin that looks for a tool by its name. It fires on her test setup but misses the same product for an owner who linked it through his own account.

The cause is described in the plugin's `shared/connector-neutrality.md`: "Tool-name prefixes differ." Cowork can hold two registrations of one product, the plugin's copy and the owner's own connector, and their tools are named in different forms:

```
mcp__plugin_small-business_<server>__<tool>
mcp__<Server>__<tool>
```

The first form is a plugin-scoped tool, and the second belongs to the owner's own connector. The file requires that anything matching on tool names match both forms. Skills call whichever entry is authorized, so either name can turn up in practice. Her check recognised only the plugin-scoped form, and she extends it to accept `mcp__<Server>__<tool>` as well.